**How is an attached file's location worked out?**

*Before I template paths for Claude Managed Agents file resources, I'd like the exact rule.*

Every file resource, meaning an uploaded file attached to a session, is placed under `/mnt/session/uploads/`. What follows that root depends on `mount_path`:

```ts
{ type: "file", file_id: file.id, mount_path: "/data.csv" }
// lands at /mnt/session/uploads/data.csv

{ type: "file", file_id: file.id }
// lands at /mnt/session/uploads/<file_id>
```

`mount_path` is optional, and it should be an absolute path when you set it. Despite the leading slash, `/data.csv` does not put the file at the container's root. Parent directories are created automatically, so a value like `/2024/q1/data.csv` resolves to `/mnt/session/uploads/2024/q1/data.csv` with no setup on your side.